Whether a notebook's author is already known to the Claude Cookbooks repository is decided by looking for the author's GitHub username among the keys of `authors.yaml`. Claude gets that username by asking the user. When the key is missing, Claude requests the author's details from the user and records them in the same file. These instructions come from `.claude/commands/add-registry.md`, the `add-registry` slash command in anthropics/claude-cookbooks.